One fat bar now sits where seven thin ones used to be. The developer of a plant-identification app moved her weekly chart to the Usage and Cost Analytics API (beta), and each model shows a single total for the whole week.

Her old call to the legacy Usage and Cost API never set a bucket size and relied on `bucket_width` defaulting to `1d`. The replacement parameter is `time_bucket_width`, and it has no default. Leaving it out asks for whole-range totals, so daily rows must be requested explicitly. In the Python SDK:

```python
import anthropic

client = anthropic.Anthropic()

rows = client.beta.organization.analytics.cost.list(
    starting_at="2026-09-07T00:00:00Z",
    ending_at="2026-09-14T00:00:00Z",
    time_bucket_width="1d",
    group_by=["model"],
)
```

The usage endpoint keeps the widths `1m`, `1h` and `1d`. The Analytics cost endpoint takes `1m` and `1h` buckets too, along with every filter. Any request that sets a width must also set `ending_at`.